**Q: We have about seven things we think set us apart, and I want all of them in our messaging. Would Anthropic's competitive-brief skill count that as a mistake?**

Yes. The competitive-brief skill in Anthropic's marketing plugin lists claiming too many differentiators as a positioning pitfall, and it says to pick the 1-2 that matter most. It names four other pitfalls alongside that one. The first is positioning against a competitor rather than for a customer need. Another is using category jargon that the customer does not use. It also warns against positioning on features rather than outcomes. The last is changing positioning too frequently, which the skill says confuses the market.